**Dict or class: telling which output-format calls to edit**

Two styles of specifying a response format appear in Python code for the Claude API, and an upgrade to `anthropic` 1.x treats them differently. When a helper method receives a model class, the line is already correct and should be left alone. When any method, helper or not, receives a plain dict, the line breaks. That dict moves out of `output_format` and under the `"format"` key of `output_config`.

```python
output_format=Model               # helper, model class: unchanged on 1.x
output_config={"format": {...}}   # raw dict: required form on 1.x
```